A data engineer at a logistics firm has two Redshift setups, a provisioned cluster and a Serverless workgroup, and needs to know how a request says which one it is meant for. The Amazon Redshift Data API reference in the redshift plugin of Anthropic's claude-tag-plugins repository sets the rule: every action that connects to the database accepts exactly one target and one auth method, and the `Database` field, which names the database to connect through, is required.

For the provisioned cluster, the target is `ClusterIdentifier`, paired with either `DbUser` or `SecretArn`:

```json
{"ClusterIdentifier": "my-cluster", "Database": "dev", "DbUser": "me"}
```

For Serverless, the target is `WorkgroupName`. Auth there is IAM, and she can optionally add a `SecretArn`:

```json
{"WorkgroupName": "...", "Database": "dev"}
```